**Q: Cost per model from Claude's legacy cost report. Possible?**

Yes, by way of the description grouping. `/v1/organizations/cost_report`, part of the legacy Usage and Cost API for Claude Console organizations, offers two groupings: `group_by[]=workspace_id` and `group_by[]=description`. Grouping by `description` makes the response include parsed fields such as `model` and `inference_geo` (the data residency geography), so you can total by model without picking apart the description text yourself.

```bash
curl "https://api.anthropic.com/v1/organizations/cost_report?\
starting_at=2025-01-01T00:00:00Z&\
ending_at=2025-01-31T00:00:00Z&\
group_by[]=description" \
  -H "anthropic-version: 2026-10-21" \
  -H "x-api-key: $ANTHROPIC_ADMIN_KEY"
```

Add `group_by[]=workspace_id` to the same request to split those costs by workspace as well. For more grouping and filtering dimensions, look at the Usage and Cost Analytics API (beta).